A polling loop runs every minute at a wedding planning service, checking whether its weekly vendor-research agent is still scheduled, whether the latest attempt started, and how far the work has progressed. The team would rather be told than keep asking.

Claude Managed Agents (beta) pushes all three kinds of news for a scheduled deployment, which is an agent that starts sessions on a cron schedule:

- **Deployment events** are webhooks for lifecycle changes, such as a deployment being paused, unpaused or archived.
- **Deployment run events** are webhooks reporting the outcome of each scheduled run. A `deployment_run` event carries the run ID as `data.id`.
- **Session events** follow the lifecycle of a started session and arrive through the event stream or webhooks.

Run records are independent of the session lifecycle, so a successful run means a session was created. To track the research itself, the team takes the run's `session_id` and follows that session's events.